The portfolio-rebalance-review skill in Anthropic's Claude for Financial Advisors plugin handles cash locked for capital calls. If a connected system has a tool for the household's upcoming private-fund capital activity, Claude calls it before treating cash as available, nets committed-but-uncalled capital-call obligations out of deployable cash, and surfaces any near-term call as a flag beside the cash figures it affects. When nothing answers for capital calls, Claude notes the gap once if the household holds private funds, and it doesn't read any account's cash as a likely call reserve.